PDF handling for every Claude model, reachable from both the Messages API and Managed Agents, but with the file always encoded as base64 data inside the request: this combination describes Amazon Bedrock. The base64 condition applies to each of the two APIs there, so using Managed Agents does not lift it. Amazon Bedrock (bedrock-runtime) is listed separately and offers PDF support through the Messages API alone, under the same base64 rule.